The night before a club show, a VJ wonders whether she can simply tell an AI assistant what she wants her visuals software to do, and have it happen right away, without clicking through every change herself. She works in Resolume Arena.

The answer is the Resolume Arena MCP Server. It is Resolume's official MCP server, the connecting piece through which AI assistants control Arena. The control happens in real time, and she gives her instructions in natural language, meaning ordinary sentences. Its tagline is "Control Resolume Arena using natural language."

She should check her version first, because the server requires Resolume Arena 7.26 or later. If her copy is older than 7.26, it doesn't meet the requirement. She can find the server as a plugin in the Claude marketplace on claude.com, at https://claude.com/marketplace/plugins/resolume-arena-mcp-server, where the listing has an "Add to Claude" button.